**Reading `stop_reason` on a `session.status_idle` event**

`session.status_idle` reports that a Claude Managed Agents session has gone idle, and its `stop_reason.type` tells whether the turn is done. With `requires_action`, the session is waiting for something from the client, so the stream has to stay in use. Every other stop reason permits the loop to exit.

```python
for event in stream:
    if event.type == "session.status_idle":
        if event.stop_reason.type != "requires_action":
            break
```

In this Python snippet, `stream` comes from `client.beta.sessions.events.stream(session_id=session.id)`.